Before committing a week to it, Amara, a freelance developer, wants a checklist of what she needs to receive live transcripts from a client's Zoom webinars.

The zoom-rtms skill in the partner-built Zoom plugin (GitHub repository anthropics/knowledge-work-plugins) lists the prerequisites for Zoom Realtime Media Streams (RTMS), Zoom's live media pipeline. The JavaScript SDK needs Node.js 20.3.0+, with 24 LTS recommended, and the Python SDK needs Python 3.10+. She also needs a Zoom app with the RTMS feature enabled: a General App for meetings and webinars, or a Video SDK App for Video SDK. Finally, she needs a webhook endpoint for RTMS events and a server to receive the WebSocket streams.

Since her client runs webinars, Amara needs a General App. If she lacks RTMS access, the skill says to post in the Zoom Developer Forum at https://devforum.zoom.us/ requesting it with her use case.